A security researcher who wants to publish a malware sample as a Model Context Protocol (MCP) server cannot do it on registry.modelcontextprotocol.io, because neither good faith nor a research purpose creates an exception. Deliberately introducing a virus, worm, Trojan horse or anything else destructive is ruled out too. So are disrupting the service, its servers or its networks, and defaming, abusing, harassing, stalking or threatening other people. These restrictions are among the Prohibitions that the terms of the official MCP Registry, in preview, place on MCP developers.